The Activity Feed of the Claude Compliance API does not hold an activity for every Compliance API call. Some calls leave nothing in the feed, and that includes calls that succeed. As a result, a search for `compliance_api_accessed` activities by a given key can return nothing even though the key made requests, and an empty result does not show that the key was unused.